**Q: My understanding is that the site-prediction feature in Medidata's Claude plugin is for tracking how sites perform once a trial is already enrolling. Is that right?**

That isn't how Medidata's listing in the Claude marketplace describes it. The tool, called Predictive Site Ranking, applies during protocol planning. According to the listing, it enables Intelligent Trials customers to predict which clinical trial sites align with their enrollment goals at that stage. Two conditions are worth keeping in mind: the stated timing is protocol planning, and the stated audience is Intelligent Trials customers. Predictive Site Ranking is one of two kinds of tools in Medidata's MCP; the other, Platform Help, is for querying Medidata's platform documentation.